An estimating manager at a foundry sent questions to a prospect and has heard nothing. She asks whether the request will be dropped automatically or just sit forgotten.

Neither happens under the `customer-inquiry-intake` skill in the Claude for Manufacturing plugin. After a configured interval with no reply, the skill tells Claude to surface the inquiry as stale, with its provisional bid/no-bid recommendation and open questions attached. The inquiry stays open, because "a timeout is never a decline." It must not go quiet either, since silent aging is how the unbid book, the requests that never get a bid, grows.

The interval is `MFG_RFQ_STALE_DAYS`, otherwise the plant profile's *RFQ stale after* line, otherwise 5 business days, stated as the default and not plant-set. The manager then decides deliberately whether to quote with exclusions or drop the job.